**Q: Which of my Claude agent's actions deserve their own tool for security reasons? Any rule of thumb?**

Start with reversibility. Anthropic's article on agent harness design (April 2, 2026) says that actions requiring a security boundary are natural candidates for dedicated tools, and that reversibility is often a good criterion for picking them. A dedicated tool is a tool defined for one action, with typed arguments that the harness around Claude can intercept or gate, whereas a bash tool hands the harness only a command string. Hard-to-reverse actions, with external API calls as the article's example, can be gated by user confirmation.